**With `limit=1` on the Compliance API Activity Feed, `first_id` and `last_id` came back identical. Did I break something? And what's inside an entry?**

Nothing is broken. The sample one-item page has the same value in both:

```json
{
  "data": [
    {
      "id": "activity_01DeFgHjKmNpQrStUvWxYzAb",
      "created_at": "2026-04-10T08:09:10Z",
      "organization_id": "org_01Wv6QeBcDfGhJkLmNpQrSt8",
      "organization_uuid": "abcdef01-2345-6789-abcd-ef0123456789",
      "actor": {
        "type": "user_actor",
        "email_address": "user@example.com",
        "user_id": "user_01TuVwXyZaBcDeFgH2JkLmN4",
        "ip_address": "192.0.2.34",
        "user_agent": "Mozilla/5.0..."
      },
      "type": "claude_chat_created",
      "claude_chat_id": "claude_chat_01CdEfGhJkMnPqRsTuVwXyZa",
      "claude_project_id": "claude_proj_01KGp4eZNug9ri4kE35RSppq"
    }
  ],
  "has_more": true,
  "first_id": "activity_01DeFgHjKmNpQrStUvWxYzAb",
  "last_id": "activity_01DeFgHjKmNpQrStUvWxYzAb"
}
```

The envelope has four fields: `data`, `has_more`, `first_id`, and `last_id`. This `claude_chat_created` activity names its organization twice, as `organization_id` (`org_...`) and as `organization_uuid`. Its `user_actor` is described by `email_address`, `user_id`, `ip_address`, and `user_agent`.